Every health check on Lena's dashboard was green, yet one Claude Code runner had picked up no new work for an hour. She had assumed a passing check meant the runner was doing its job.

A runner in a Claude Code self-hosted environment (public beta on Team and Enterprise plans) serves `GET /healthz` on port 8080 by default, and `--health-port` changes the port. Once startup is complete, the endpoint answers `200` as long as the process is alive. Probes against it therefore catch a dead process, but a stuck one passes.

To notice a runner that has stopped polling for work, she should alert on the `last_poll_age_seconds` series exposed by `/metrics`. The two signals cover different failures: `/healthz` handles a process that died, and the metric handles one that is alive but no longer polling.